Moving a task into a Cowork project grants partial access in organizations that deploy Claude Desktop with their own model provider. The moved task can use the files that were added to the project, but it can't use the folders connected to the project. The access it gained stays with it even if the task is later moved out of the project.